**Worked example: interpreting three entries from `anthropic_rbac_groups`**

Suppose an administrator reads RBAC (role-based access control) Groups with `anthropic_rbac_groups`, a data source in the public beta Anthropic Terraform provider, and gets three entries in `items`. The values are hypothetical.

| Entry | `name` | `source_type` | `role_ids` |
|---|---|---|---|
| A | Engineering | `"direct"` | two role IDs |
| B | Engineering | `"scim"` | empty list |
| C | Support | `"scim"` | `null` |

**Why do A and B share a name?** The `name` attribute is not uniqueness-enforced, so a repeat is possible. The `id` attribute, a String holding the ID of the RBAC Group, is the value to look at when telling them apart.

**Where did each group come from?** Entry A has `source_type` set to `"direct"`, which marks a group created directly, for example in the organization's admin settings. Entries B and C show `"scim"`, meaning the identity provider provisioned them. No other values are available.

**Do B and C both lack roles?** `role_ids` is a List of String naming the RBAC Role IDs attached to the group. B returned a list with no IDs in it. C returned `null`, which means role data was temporarily unavailable, so nothing can yet be concluded about its roles. The administrator should retry to distinguish that `null` from an empty list.

**How would B get a role?** The administrator would go to the admin settings, where role attachment is managed. On this API it is read-only.